**A system message with nothing in it: mistake or feature?**

*Reading a teammate's Claude Messages API logs, I found a `system` entry in `messages` with empty `content`, right after an assistant reply. I thought system messages couldn't go there.*

Check whether it sets `output_config.effort`. An entry with `role: "system"`, empty `content`, and only `output_config.effort` is an effort-only system message, a beta feature that changes the effort level partway through a conversation. It may follow any turn, an assistant reply included, but it goes after everything already sent.

One exception matters. Consecutive `system` messages are judged together, so an effort-only message next to one that carries content follows the content rule: directly after a `user` turn (or an `assistant` turn ending in a server tool result), and either last in `messages` or directly before an `assistant` turn.